A timezone bug slipped into a ferry booking app even though an automated reviewer had read the change. Looking back, the developer finds this line in the reviewer's prompt: "only report high-severity issues."

Claude Opus 5 might follow wording like that literally and report less than it otherwise would. The phrase "be conservative" carries the same risk. The restriction works against the model's strength, since Claude Opus 5 finds real bugs at a high rate per pass and its additional findings are mostly real issues rather than false positives.

The setup that suits it splits the job in two. In the first step, the prompt drops the restrictive line and asks Claude Opus 5 to report everything it finds. In the second step, a separate pass filters that list down to what the ferry team wants to see. Severity thresholds belong in the filtering pass.